Lead lists that were right only about 13% of the time, and expensive to produce, had sellers and marketers chasing dead-end prospects. This was the starting point at Cox Communications before its work with Claude, as told in a Claude customer case study from June 29, 2026. On top of that weak data, Cox field sellers prepared by hand, researching prospects one at a time in Salesforce and assembling prep sheets that they sometimes printed for sales meetings.